Two teammates are each building something that pushes outside messages into Claude Code. Mateo's is already packaged as a plugin, while Lena's is still a lone script listed in `.mcp.json`. Both are channels, MCP servers that push events into a session, and during the research preview neither is on the approved allowlist. They test with the same flag, `--dangerously-load-development-channels`, but name their work with different entry types:

```bash
# Mateo: a plugin under development
claude --dangerously-load-development-channels plugin:yourplugin@yourmarketplace

# Lena: a bare .mcp.json server with no plugin wrapper yet
claude --dangerously-load-development-channels server:webhook
```

The `plugin:` form gives the plugin name and its marketplace. The `server:` form gives the server's name from the MCP config, `webhook` in Lena's case. Either way Claude Code asks for confirmation first, the `channelsEnabled` organization policy still applies, and the flag isn't meant for untrusted channels.